Quality metrics rose across the board in offline evaluations when Descript moved from Claude Opus 4.5 to Claude Opus 4.6, even though the agent harness surrounding the model was left unchanged. The claude.com case study treats this as the payoff of a bet. Descript had reasoned that giving a generalized agent broad context and low-level tools would let it benefit as frontier models grew more intelligent, and that was the thesis behind Underlord.